**Is there a way to say "this list needs at least one item" or "this string is a date" on a Java class used for Claude structured outputs?**

Yes. The Claude Java SDK, which derives the JSON schema for Claude's response from your class, accepts Swagger Core (OpenAPI 3) annotations for type-specific constraints. Import `@Schema` and `@ArraySchema` from `io.swagger.v3.oas.annotations.media`:

```java
import io.swagger.v3.oas.annotations.media.ArraySchema;
import io.swagger.v3.oas.annotations.media.Schema;

static class Article {

    @ArraySchema(minItems = 1)
    public List<String> authors;

    @Schema(format = "date")
    public String publicationDate;
}
```

`@ArraySchema(minItems = 1)` sets the minimum length of `authors`, and `@Schema(format = "date")` gives `publicationDate` a date format. Structured outputs support only a subset of JSON Schema. The Java SDK doesn't transform schemas, so its local validation rejects unsupported constraint keywords.